Declaring which agents a coordinator can hand work to happens at agent creation in Claude Managed Agents (beta). With the Python SDK, pass `client.beta.agents.create` a `multiagent` argument of type `multiagent_20261001`, enable `subagents` in it, and put the delegation targets in a list there. That list, known as the coordinator's roster, is named `predefined_agents`. Below, its sole entry lets the agent delegate to copies of itself.

```python
multiagent={"type": "multiagent_20261001",
            "subagents": {"type": "enabled", "predefined_agents": [{"type": "self"}]},
            "workflows": {"type": "enabled"}}
```